A slow shell command run through the bash tool can't be reported as still running in the Claude Messages API. Async calls are limited to custom tools that the request defines, which excludes the bash tool, the wait tool and any other tool that isn't custom. Calls to those tools get a single final result once the tool is done. If `messages` already hold a running result for one, swap the call's results for that final result. Until then, the request fails with the 400 error `only when the call's tool is a custom tool that the request defines`.